**Next quarter we're splitting "Billing" into two queues and adding a category for a new product line. With Claude doing the ticket routing, does that mean relabeling our history again?**

Extensive relabeling isn't needed. Claude can easily adapt both to changed class definitions, like your billing split, and to brand-new classes, like the one for the product line, without an extensive pass over training data.

Your worry makes sense if you come from traditional machine learning (ML), where changing an established approach is laborious and data-intensive. That contrast is a recognized reason to choose Claude: when classification categories are likely to evolve along with your product or your customers' needs, Claude is a better fit for ticket routing than a traditional ML classifier.